Finding which diligence request categories have nothing in the virtual data room (VDR), so that a follow-up request can be made, requires mapping the room's folders against the request list first. Claude is instructed to do this mapping, and to pull the VDR index when an MCP connection to Box, Intralinks or Datasite is available. This inventory is the opening step of diligence-issue-extraction, a skill in Anthropic's corporate-legal plugin on the claude-for-legal GitHub repository.